A marketing lead at a publishing house wants to pass something she made in Claude to the design team, but she can't see that team listed anywhere. She asks the IT administrator whether it was ever set up.

The team's group may well exist. On Claude Enterprise, groups are visible only to admins by default, so a member who isn't an admin doesn't see a group until an admin changes its settings.

To change this, the administrator goes to Organization settings > Groups, opens the design group, and chooses three things: who can discover the group, who can share with it, and who can see its members. If the marketing lead wants to share a skill, which Anthropic announced in beta on August 13, 2026, an admin also turns on Share with groups in Organization settings > Plugins & skills. Where custom roles are used, her role must allow it too.